**Q: Can I nominate myself for a role on the MCP contributor ladder? And if I do, does that let me skip finding sponsors?**

Yes to the first question, no to the second. The Model Context Protocol (MCP) project lets you nominate yourself or be nominated by a sponsor, but a self-nominee needs the same sponsors as anyone else seeking that role.

A Maintainer nominee, for example, needs one Maintainer or Core Maintainer as sponsor. A Member nominee needs two Members or Maintainers from different organizations, or one Core Maintainer or Lead Maintainer. If you self-nominate, you open the issue in the specification repository with the nomination template and links to your qualifying contributions, and your sponsors then confirm their support in that thread.